**`allowed_domains` and `blocked_domains` are editable while a session is idle**

`allowed_domains` (the only hosts a web tool can reach) and `blocked_domains` (hosts it can never reach) are set on the `web_search` and `web_fetch` entries of the agent toolset in Claude Managed Agents (beta). The values that a session starts with can be replaced later. When the session is idle, update its tools with the new lists, and they govern the remainder of that session. The API validates the lists on that update, as it does whenever a session request supplies `tools`.